**Q: Could someone show a full example that masks only the GitHub CLI token in Claude Code's sandbox and locks the file if the format changes?**

Put this in user or managed settings:

```json
{
  "sandbox": {
    "credentials": {
      "files": [
        {
          "path": "~/.config/gh/hosts.yml",
          "mode": "mask",
          "extract": "oauth_token:\\s*(\\S+)",
          "maskDuplicates": true,
          "onExtractNoMatch": "deny",
          "injectHosts": ["api.github.com"]
        }
      ]
    }
  }
}
```

The `extract` pattern captures the `oauth_token` value in the `gh` hosts file, and `maskDuplicates` covers copies of it elsewhere in that file. With `onExtractNoMatch` at `"deny"`, the file becomes unreadable when the pattern finds no match.

Substitution also requires `sandbox.network.tlsTerminate`, with `api.github.com` listed in `sandbox.network.allowedDomains`. Masking works this way on Linux and WSL2; macOS makes the file unreadable instead.